A simple greeting sent to Claude from Java needs a token limit, a user message and a model. In the example below, these are `1024L`, the text "Hello, Claude" and the constant `Model.CLAUDE_OPUS_5_6`. The Anthropic Java SDK collects the three values through the builder of `MessageCreateParams`, a class that sits beside `Model` in `com.anthropic.models.messages`.

```java
MessageCreateParams params = MessageCreateParams.builder()
    .maxTokens(1024L)
    .addUserMessage("Hello, Claude")
    .model(Model.CLAUDE_OPUS_5_6)
    .build();
```